When all requests in a Claude Message Batch depend on the same long document, that document can be placed in a common system prompt and marked for caching. In the Anthropic Python SDK, the system prompt is a list of text blocks, such as a short role instruction followed by the document: `shared_system = [{"type": "text", "text": "You are a literary analyst."}, {"type": "text", "text": large_document_text, "cache_control": {"type": "ephemeral"}}]`. Every request's params then include `system=shared_system`. This is prompt caching, switched on by the `cache_control` field on the document block.